**How to read error details from the Claude platform Workspaces API**

Errors from the Workspaces API carry a `details` object. Some of these objects hold only an `error_code`, and others add one more member. These steps cover four of them.

```
KeyProfileMismatchErrorDetails
  error_code: "key_profile_mismatch"

StorageProfileMismatchErrorDetails
  error_code: "storage_profile_mismatch"
  field: string

WorkspacePolicyViolationErrorDetails
  error_code: "workspace_policy_violation"
  field: WorkspacePolicyField

WorkspaceCreatedIncompleteErrorDetails
  error_code: "workspace_created_incomplete"
  workspace_id: string
```

1. Start with `error_code`, because it determines which other members are present.
2. For `key_profile_mismatch` (HTTP 400), expect nothing further in the details. The code means that the External Key and the Workspace would not have the same user profile after the request. Either both carry the same profile or both carry none.
3. For `storage_profile_mismatch` (HTTP 400), read `field` as a plain string. It names the storage setting that doesn't match the Workspace's user profile. The Workspace and its storage are required to have the same user profile, or both to have none.
4. For `workspace_policy_violation`, read `field` differently. Here it has the type `WorkspacePolicyField` and identifies the request field covered by the rule that was broken. The one documented value is `"external_key_id"`, and other values may be returned.
5. For `workspace_created_incomplete`, take `workspace_id`, which is the ID of the Workspace that the request did create. Do not send the create again.